Noor has repaired the server that publishes her company's signing keys, but Anthropic's fetching of those keys remains paused after the earlier failures. She looks after developer tooling and wants to switch it back on.

For an Anthropic federation issuer (a registered external OIDC identity provider), a set `jwks_polling_disabled_at` in the Anthropic Terraform provider's `anthropic_federation_issuer` data source signals the pause. Polling of the JSON Web Key Set (JWKS) is re-enabled by sending this value via the issuer update endpoint (POST), once the upstream JWKS endpoint is fixed:

```
jwks_polling_disabled: false
```

One restriction decides how Noor sends it. An OAuth caller cannot send this when the issuer backs a rule with any scope other than `workspace:developer` or `workspace:inference`. If even one rule behind her issuer has a different scope, she must use a Console session instead.